**What Remote Control stores on Anthropic servers**

While Claude Code Remote Control is connected, the session transcript is stored on Anthropic servers. The transcript includes your messages, Claude's responses, and tool activity. Storing it keeps the conversation in sync across your devices and lets the session reconnect after a network drop. Stored transcripts are retained under the Data usage policy. Execution and filesystem access stay on your machine throughout.